An operations manager piloted Claude Desktop on Claude Platform on AWS with one shared, long-lived key in the configuration. Now engineers want Code sessions on remote servers over SSH, some of which other teams administer. He asks where the key ends up.

Unless a launcher supplies the credential, Claude Desktop hands the key to the SSH host. That is true of an API key and of the key that a helper script prints. On the host, the same user account can get it, and so can a root user. Two measures follow. He should prefer a helper script, a script on each device that prints the key, and have it print a short-term key. He should also put only hosts that he trusts in `sshHostAllowlist`.